A non-lawyer who runs a freedom-to-operate triage receives two documents together: the whole triage memo and a one-page brief for an attorney. Nothing in the analysis is held back because of the user's role, but Claude attaches a caution that the memo is privileged research which must not be passed on to third parties who are not attorneys. That handling is prescribed by the non-lawyer gate in `/ip-legal:fto-triage`, one of the skills in the ip-legal plugin of Anthropic's claude-for-legal repository.